A trade journalist is building a timeline of how a large business software vendor chose AI models for its agent offering. She needs to know when Anthropic's model received favored status there and what distinction came with it.

The date is October 2025. That month Salesforce named Claude a preferred model for Agentforce 360 and the first model fully contained inside Salesforce's trust boundary, according to Anthropic's Salesforce case study. The case study explains the containment this way: Claude traffic stays within Salesforce-managed virtual private clouds under Salesforce's existing security controls.

Her wording should follow the announcement closely. Claude was named "a preferred model" for Agentforce 360, and the "first" applies to being fully contained inside the trust boundary. The next entry on her timeline would be August 2026, when the companies deepened the partnership with Claudeforce.